**Steps of the daily Security posture check (Compliance API)**

The daily check compares stored attestation activities with current results. Begin it after the day's re-read of the Activity Feed completes, so that late activities are stored.

1. Call List organizations to get each linked organization's `uuid`.
2. Call the Security posture endpoint once per organization.
3. Apply the set-aside rules, which remove what cannot be compared.
4. Group the remaining stored activities by security control and take the newest by `created_at`, if any.
5. Find the one decision-table row that fits each control, giving Match, Expected, or Look into.